**Decision guide: which set of Claude thinking rules applies to your question?**

Anthropic splits the rules for thinking on the Claude API into several topics. Sorting a question into the right topic first avoids applying a rule from the wrong place.

**Is the question about what goes in the request?** That belongs to thinking configuration. The `thinking` field is where thinking is set up. Each model has its own handling of each value, so the answer depends on both the value and the model. Display defaults and the limits that come with thinking also belong here.

**Does the application give Claude tools?** Thinking can be combined with tool use, and the tool loop (the repeated exchange of tool calls and tool results) has rules of its own. They settle four matters: the blocks that the application returns to the API, changes made partway through a turn, tool choice, and the places where thinking shows up.

**Is the question about progress updates?** These are blocks that certain models write in the response as part of the thinking feature. Start by checking whether the chosen model writes them at all. The remaining rules describe the position of the blocks, their streaming behavior, and what to do when a response stops early.

**Does the application use extended thinking?** Extended thinking has a separate reference, apart from the general thinking topics. Budget rules, supported models, interleaving, turn structure and caching for extended thinking are all found there.

One question can fall under two topics. An agent that calls tools while using extended thinking has to satisfy the tool-loop rules and also the extended thinking rules on interleaving and turn structure.